**Worktree as a saved environment default**

**Worktree** in the Claude Desktop Code tab can be set as the default for a saved local or SSH environment. You set it when you create the environment or when you edit it. The option runs a session in its own Git worktree, an isolated copy of a project that is a Git repository, and is otherwise off by default. Setting it on the environment is also the route to use when the prompt box is in the middle of the window and a saved environment hides the **Runs on** menu.